**I forward one agent's output into another Claude Managed Agents session as a user message. It mostly works, but now and then I get a 400. What could be in there?**

Check the forwarded content for `{"type": "redacted"}`. In Claude Managed Agents (beta), that block is a placeholder for content withheld by Anthropic model policy, and it has no other fields. It appears only in content that the platform emits, and the API rejects any user event that includes one with a 400 error. Drop such blocks before you send. In Python, with the content blocks held as dictionaries in a list called `blocks`:

```python
forwardable = [b for b in blocks if b["type"] != "redacted"]
```